Offboarding someone from a self-hosted Claude Managed Agents server doesn't halt the agent runs they scheduled, and neither does removing their role. The permanent fix is for an administrator to archive every scheduled deployment the person created. Finding them starts in the identity provider with the person's subject, which the server takes from the `sub` claim or from another claim chosen with `subject_claim`. The administrator lists scheduled deployments by that subject and checks the creator on each result before archiving.